After a long session, a furniture-assembly support chat carries a recap of everything the customer has tried, and that recap rides along unchanged on each later turn. The developer would like it cached.

The recap is a `compaction` block, produced by threshold compaction (beta header `compact-2026-01-12`) on the Claude Messages API and passed back on subsequent requests. It accepts a prompt caching breakpoint directly. Add `cache_control` to the block within the `assistant` message:

```json
{
  "role": "assistant",
  "content": [
    {
      "type": "compaction",
      "content": "[summary text]",
      "cache_control": {"type": "ephemeral"}
    },
    {"type": "text", "text": "Based on our conversation..."}
  ]
}
```

The summarized content is then cached for later requests. Each new compaction produces a new summary that must be written to the cache, so a second breakpoint at the end of the system prompt keeps that prompt cached separately.